# Case study: from a suspicious result to a deployed fix

A team uses Claude Managed Agents (beta) to check translated product listings. Their `checker` agent has dynamic workflows: it writes a workflow of phases and starts a run whose threads each handle part of the job. A second agent, `catalog-lead`, lists `checker` at a specific version in `subagents.predefined_agents`.

**Reading the workflow.** The team reads the workflow of a run whose results looked too uniform and finds four problems:

- The correction phase depends on a list of flagged listings, and that list can be empty.
- The prompts for the reviewing agents use "confirmed" without defining it.
- One phase returns a confidence value that no later phase uses or checks.
- Two reviewers are supposed to judge independently, yet nothing in their prompts keeps either out of the other's notes. A run's threads share the session's container and files, so those notes are readable.

**Applying the fix.** They revise the system prompt of `checker` and send it with `agents.update()`. The agent keeps its ID and gains a new version. Sessions already created continue on their starting version, and new sessions without a pinned version take the new one.

**Finishing the rollout.** Two references still point at the old version. The nightly job pins a version in code, so the team edits that pin. The entry inside `catalog-lead` also stays at its listed version, so they update `catalog-lead` and resend the list, choosing to name the new version; naming no version is the other option. An entry in `workflows.predefined_agents` would need the same resend.